Reviewers at Sofia's subscription service argue about what "risky" means. One flags every visible change, and another cares only about payments. She wants a single written scale applied to each pull request.

A custom classifier in Claude Approvals, in public beta for Team and Enterprise plans, puts the scale in a file that a Claude model answers from. This one rates risk:

```yaml
# .claude/classifiers/change_risk/def.yml
version: 1
description: "How risky is this change to ship?"
model: opus
prompt: |
  Rate how risky this change is to ship.
  high: it touches sign-in, billing or a data migration.
  medium: it changes behavior a user can see.
  low: anything else.
  When two ratings fit, pick the higher.
outputs:
  risk: { type: ordinal, values: [low, medium, high] }
```

The `prompt` says what each rating means and settles ties by asking for the higher one. `model: opus` has an Opus model answer. The single output, `risk`, lists its `values` from least to most. Sofia's rules in `.claude/approvals.yml` refer to it as `repo/change_risk`.